**Timeline: the later stages of the commercial-legal cold-start interview**

The cold-start-interview skill belongs to the commercial-legal plugin in Anthropic's claude-for-legal GitHub repository. Its later stages move from stated preferences to evidence to a written document.

**During Part 3: review workflow.** Among the escalation questions, Claude asks how a review should start. The `confirm_routing` preference, on by default, has the reviewer check the routing decision with the user first, covering which skills will run and which exhibits attach to which skill. The alternative is to proceed silently.

**Part 4: seed documents.** The team shares templates and signed agreements. The skill says of this stage, "This is the most important part," because it shows the positions a team really signs as opposed to the ones it describes as standard.

**Ingestion.** Templates are read first to extract starting positions for each playbook category. Signed agreements come next and yield the actual terms. Claude then computes the delta, meaning the places where signed agreements depart from templates or stated positions, which the skill calls "the real playbook." The last step is a search for patterns by agreement type and counterparty size, since teams often hold different effective fallbacks for enterprise and startup counterparties, or for vendor and customer paper.

**Just before writing.** The skill tells Claude to re-read the playbook, escalation matrix, templates and signed agreements shared in Parts 2, 3 and 4, and not to depend on its memory of the earlier conversation.

**Writing the practice profile.** Claude is to use the team's own words where possible. The profile is meant as a document about the team, one its members will read and edit, and the skill states that it is not a config file.